**Q: If I start a Cowork task from Claude Desktop on a folder of statements, everything gets processed on my laptop, correct? And can I quit the app once it's going?**

Neither assumption holds. When you start a Cowork task from the Claude Desktop app, the files Claude uses are processed on Anthropic's servers, even though they are stored on your computer. The app is the path Claude takes to those local files, and that path exists only while the app is open. If Claude is cross-referencing your bank statements against your chart of accounts from a local folder, leave Claude Desktop open so it can keep reaching them.